The quickest path looks obvious to a developer at an employee-benefits administrator: tell Anthropic that the company's existing Claude organization handles no health data, and carry on in it. The company has a Business Associate Agreement (BAA) with Anthropic and also has Legacy Zero Data Retention (ZDR). Its spreadsheet-assistant vendor asked it to apply for extra safeguards.

That shortcut must not be taken. A company with both a BAA and Legacy ZDR should use Enterprise Frontier Safeguards (EFS, in beta) in a new organization. It must not confirm that its current organization is free of protected health information (PHI). The rule covers both channels: the Verification Portal, which is Anthropic's site for applying to programs, and the Anthropic account team.

The new organization still faces the usual limit. On Claude Platform, EFS access goes only to organizations that don't process PHI.